**How several mods share one event in Claude Code**

When more than one Claude Code mod has a hook (an event handler function) for the same event, the event passes from one hook to another and reaches Claude Code's built-in behavior last. This arrangement is a middleware chain. A hook moves the event forward by calling the handler it received as its third argument, and what that call resolves to is the event's result. The call is written `next(e)`, where `e` is the event.

```javascript
on('prompt.submit', async ($, e, next) => {
  // runs another mod's hook, or Claude Code's own behavior
  return next(e)
})
```